**One platform for chat and agents: where are refusals listed for both?**

*We're building a streaming chat feature and an autonomous agent, and our architecture review asks where safety stops are covered for each and at what maturity.*

Two platforms list streaming refusals, the stops that safety classifiers make while a response streams, for both APIs: the Claude API and Claude Platform on AWS. Their statuses match:

| API | Status | Models |
| --- | --- | --- |
| Messages API | Available | All models |
| Managed Agents | Beta | All models |

The behavior is always on in both APIs. Amazon Bedrock, Amazon Bedrock (bedrock-runtime), Claude Models on Google Cloud (Anthropic managed and Google managed) and Microsoft Foundry list streaming refusals for the Messages API only. Note that Claude Platform on AWS and Amazon Bedrock are separate entries.